Kwame is a graduate student comparing how different AI systems handle everyday phone tasks. He worries that a tool for controlling a handset will tie him to one vendor's model and make his comparison impossible.

The Android-MCP listing in the Claude marketplace addresses this with a key feature called "Bring Your Own LLM/VLM". Its description is one line: "Works with any language model." Android-MCP is an open-source MCP server that bridges AI agents and Android devices, and the choice of model is left to whoever sets it up. By the listing's claim, Kwame can keep Android-MCP as the link to the phone and change the language model behind his agent, using each one for tasks such as app navigation and UI interaction.